**`HKLM\SOFTWARE\Policies\ClaudeCode`**

`HKLM\SOFTWARE\Policies\ClaudeCode` is the machine-level Windows registry key that holds Claude Code managed settings, meaning the policy an organization deploys to developers. The policy is stored as JSON in a value named `Settings`, of type `REG_SZ` or `REG_EXPAND_SZ`. A second mechanism, meant for cases where the machine-level key can't be written, uses an identical `Settings` value at the matching HKCU path:

```text
HKLM\SOFTWARE\Policies\ClaudeCode
HKCU\SOFTWARE\Policies\ClaudeCode
```